**`CLAUDE_CODE_USE_BEDROCK` and the Code Mode block**

`CLAUDE_CODE_USE_BEDROCK` is one of Claude Code's cloud provider variables, and a user who sets such a variable in their shell or user settings can start Code Mode without receiving server-managed settings. Code Mode is the experimental feature where Claude writes JavaScript to make tool calls; with a cloud provider it needs v2.1.331 or later. This matters to administrators who block the feature by setting `CLAUDE_CODE_EXPERIMENTAL_CODE_MODE` to `0`. If your users can connect through a cloud provider, deploy that variable through MDM or a managed settings file.